A Microsoft 365 administrator inherited a spreadsheet of document labels that his predecessor supposedly blocked in Claude. He suspects that it is out of date and wants the real list.

The Compliance API's effective organization settings endpoint, GET `/v1/compliance/organizations/{organization_id}/settings`, returns it as `purview_blocked_sensitivity_labels`, the organization's own list of blocked Microsoft Purview sensitivity labels. Each entry has `entra_tenant_id`, the ID of the Microsoft Entra tenant that the label belongs to, and `label_id`, the label's ID in Microsoft Purview.

```json
{
  "name": "purview_blocked_sensitivity_labels",
  "type": "purview_blocked_sensitivity_labels",
  "value": [
    {"entra_tenant_id": "entra_tenant_id", "label_id": "label_id"}
  ]
}
```

Two limits matter before he replaces the spreadsheet. Labels blocked for the same tenant in another way, such as by another organization, are not included, so a label missing here may still be blocked. Where label blocking is not available, a listed label may not actually be blocked.